Claude Opus 4.5 is not listed for thinking between tool calls on Amazon Bedrock, though Claude Haiku 4.5 is. Both models are listed on Amazon Bedrock (bedrock-runtime), Claude Models on Google Cloud (Anthropic managed), Claude Platform on AWS and the Claude API. On each of these platforms the status is beta, the API is the Messages API rather than Managed Agents, and extended thinking, which is deprecated, is required. The feature is interleaved thinking, and its beta header is `interleaved-thinking-2025-05-14`.